A logistics company's email triage service has a cheaper Claude API configuration that won on the test set. The developer would like to see how it handles real shipment complaints before customers depend on it.

The step that fits is a shadow-run: running the winning configuration on live traffic before cutover, while the current configuration remains in production. Eval evidence settles whether each individual change is kept or reverted, and the shadow-run comes afterward, ahead of the switch.

It has a price. A shadow-run roughly doubles production spend for as long as it runs, so it deserves its own approval, separate from the budget set aside for eval runs. After cutover, the developer keeps the eval running and confirms the savings in the usage and cost reports, where the service's traffic can be attributed.